**Q: My understanding is that the S&P Global tear-sheet skill would rather show "N/A" than a number that fails its math checks. Is that correct?**

Yes, with one step in between. When an arithmetic validation fails, such as a margin, growth rate or valuation cross-check, the tear-sheet skill first tells Claude to attempt a recalculation from raw data. If the result is still inconsistent after that, the metric is flagged as "N/A" rather than published with an incorrect number. The skill, which is part of the partner-built S&P Global plugin in anthropics/financial-services, gives its reason in one sentence: "Quiet math errors in a tear sheet destroy credibility."